A `request completed` line with status 421 or a redirect, seen in the log of a Claude Enterprise MCP tunnel proxy, reports what the MCP server itself answered. The proxy hands the server's response back unchanged. For that reason the fix lies in one of two places: the MCP server's settings or the URL of the connector that Claude uses to reach it.